**Request tier increase**, found at platform.claude.com/spending/rate-limits in the Claude Console, asks for higher Claude API rate limits or a higher monthly spend cap. Anthropic support (support.claude.com) can raise limits too and is the contact for urgent needs. Claude Platform on AWS labels its button **Request higher limits**. Using that button takes the Admin role in the Claude Console together with two IAM actions, `ListAccountRateLimitIncreaseRequests` and `CreateAccountRateLimitIncreaseRequest`.